One test out of twenty keeps failing in Hannah's Claude Code plugin for data-pipeline reviews. She has been moving the other nineteen folders aside so that she can iterate on the broken one without paying for model calls on the rest.

Moving folders is unnecessary, because `claude plugin eval` (Claude Code v2.1.269 or later) accepts a single case file as its target. She passes the path of that case's `prompt.md` or its `case.yaml`:

```bash
claude plugin eval evals/schema-drift/prompt.md
```

Only that case runs. Claude Code loads the plugin that encloses the file, so the case still exercises her plugin. When the fix looks right, she goes back to `claude plugin eval .` from the plugin root to run the whole suite.